A team that runs Claude Mythos 5.1 and wants fallback credit on Microsoft Foundry finds that model on one hosting option's list only. The Azure-hosted list stops at Claude Opus 5.5, Claude Opus 5, Claude Sonnet 5.6 and Claude Sonnet 5.5, omitting every Mythos and Fable model as well as Claude Opus 5.6. For this Messages API beta, which makes a retry after a refusal cheaper, those omitted models appear under Microsoft Foundry (hosted on Anthropic).